**Q: Our proof of concept with Claude Platform MCP tunnels is finished. What's the action for decommissioning the tunnel, and can I undo it if the project comes back?**

The action is **Archive**, in the Claude Console, and you can't undo it. An MCP tunnel routes traffic to MCP servers running in your private network. As soon as you archive one, it stops accepting connections, and that change is permanent.

If the project has a real chance of returning, decide that before you click, because you would need a different tunnel for it afterward. Archiving requires the admin role in your organization. MCP tunnels on Claude Platform are in research preview.